After selling its boat-rental subsidiary, an outdoor-recreation group notices that past Claude totals shrank, even for weeks when it still owned the business.

The group reports through the beta Usage and Cost Analytics API with a `read:analytics` key created at the parent organization level. With such a key, both the usage and cost endpoints sum across child organizations, meaning the organizations linked under the parent. Membership is judged at the time of the request, not the time of the usage. A child that has left contributes nothing for any period, while a newly linked child contributes even its usage from before it joined.

One more exclusion is invisible. Child organizations with HIPAA readiness enabled are left out of the report, and nothing in the response signals it, so the summed figure may not cover every linked organization.